Whether a trademark is actively monitored or only reviewed reactively depends, in Anthropic's ip-legal plugin, on whether the user named it as a watched mark. The plugin's cold-start-interview skill says a watched mark receives active monitoring and an unwatched one waits for reactive review. It also says this information passes to infringement triage and to the portfolio renewal watcher. Users supply it in the interview's brand protection questions, found in the claude-for-legal GitHub repository.